# Decision Guide: Which On-Call Kit Measure Answers Your Question

Anthropic's On-Call Kit (`anthropics/oncall-kit`) places Claude in an incident channel to post first-pass diagnoses. Its `eval/replay.md` file describes a replay protocol, which grades Claude's triage of resolved incidents, along with three operational metrics tracked every week: on-call health, a rubber-stamp fraction and a "bad change escaped" counter. Choose among them by the question being asked.

**"Is faster triage protecting the system?"**
Check the "bad change escaped" counter, which `eval/replay.md` calls the north-star number. Each team picks its own equivalent of "PRs reverted because a bad merge got through" and trends it on a dashboard people already view.

**"Where are the incident and paging numbers, and what does collecting them cost?"**
Open the weekly handoff (see `skills/handoff/`). On-call health is a required section there, so no extra measurement effort is needed. Its raw data comes from the paging audit trail under CLAUDE.md rule 3a.

**"How well does Claude triage inside an incident?"**
The weekly metrics leave a gap here, as the kit admits. The answer depends partly on judgment, framed as "what fraction of this investigation did the human still have to do?", and begins as vibes. Run the replay protocol when a number is needed, and keep tracking the three metrics each week either way.

**"Are people still challenging Claude's diagnoses?"**
Do not turn to the replay score, since the evaluation does not measure this. The kit regards acceptance without pushback as a regression in team culture that replay grading will miss, and it tells teams to watch for it in the threads.